**Q: Okay, I've pasted the Claude job into my YAML and saved my API key in GitLab. How do I check that it works?**

With the Claude Code job in `.gitlab-ci.yml` and the `ANTHROPIC_API_KEY` variable in place, there are two ways to test Claude Code for GitLab CI/CD, which is in beta. You can run the job manually from **CI/CD** → **Pipelines** in GitLab. Or you can trigger it from a merge request (MR), which lets Claude propose updates in a branch and open an MR if needed.

Neither test depends on `@claude` comments. Mention-driven triggers are an optional addition that needs a webhook and an event listener.